**Q: I've got a few Claude Managed Agents set up in my workspace already. Is there any way to just talk to them from Claude Desktop instead of writing a front end?**

Yes. The quickstart titled "MCP server (TypeScript) × Claude Managed Agents", in the `managed-agents/mcp-server-typescript` folder of the anthropics/claude-quickstarts GitHub repository, does this. Managed Agents are agents that Anthropic runs for you, with server-side sessions. The quickstart is a thin MCP (Model Context Protocol) server that wraps the Managed Agents Sessions API. Once it is connected, Claude Desktop, Claude Code or claude.ai can start the agents already in your workspace and chat with them as if they were tools.